A member wondering about data privacy in the Claude account they use through an organization's Team or Enterprise plan is encouraged to raise the question internally. For these Claude for Work plan accounts, Anthropic points members toward the people in their own organization who own the account, whether that is one account owner or several.